**GIS Cloud as a Claude plugin: an overview**

GIS stands for geographic information system, the class of software used to map and analyze location data. GIS Cloud appears in the Claude marketplace as a plugin whose stated purpose is to run a complete GIS workflow in plain language. Five areas are named in its tagline: maps, data, analysis, field apps and reports.

GIS Cloud describes itself in that listing as an AI-native, cloud GIS platform, and it contrasts its approach with desktop software. A user does not click through a desktop GIS. The user states the desired result, and Claude performs the work across the user's whole GIS Cloud account. The listing says this covers the full lifecycle, beginning with field data capture and continuing to maps, analysis, apps and reports.

Claude does this work through the GIS Cloud MCP server, which supplies the named tools that Claude calls. Its capabilities can be read in lifecycle order:

1. **Collection.** Claude can build Mobile Data Collection forms for field teams.
2. **Storage.** Files can be imported into PostGIS tables, and Claude can manage tables, datasources and bookmarks.
3. **Mapping.** Claude can create and style maps and layers, and it can add, edit and query features.
4. **Analysis.** The server supports spatial analysis and structured SQL over the user's data.
5. **Output.** Results can take the form of live interactive maps that Claude renders, or of generated PDF and Excel reports.

Because all five stages sit behind one server, the same plugin handles both the form that a crew fills in and the report that is produced later.